Tracing a configured value back to its origin is possible in Claude for Manufacturing because onboarding logs every file from Step 2. A row gives the file name (File), what it was taken to be (Identified as), which steps it supplied (Fed) and where it stands (Status). In the plugin's example, `Fairview shifts 2026.pdf` was identified as a shift calendar, fed Step 4 and is confirmed. The rows are stored in the plant profile under `### Documents read at setup`.